An IT administrator listed a connector in her company's configuration for the legal team, yet the setup report shows a hollow circle beside it where she expected a check mark. This is the intended behavior of the `cold-start-interview` skill in the claude-for-legal `employment-legal` plugin. When probing integrations, the skill tells Claude to report ✓ only if an MCP tool call actually succeeded. A connector that is configured but untested is marked ⚪, with a one-line how-to for confirming it. The skill forbids reporting ✓ from `.mcp.json` declarations alone, because doing so misleads users into thinking something is wired up when it isn't. She can follow the one-line how-to and then run `/employment-legal:cold-start-interview --check-integrations`, which re-runs the connection check and rewrites the `## Available integrations` table.